**Do I need to filter work items by type?**

*Reviewing a teammate's drain loop for our Claude Managed Agents self-hosted sandbox. There's no check on `work.data.type` before `handle_item`. Isn't that a bug if something other than a session shows up in the queue?*

That loop is fine. A drain loop claims items from the environment's work queue until it's empty and hands each to `handle_item`, the SDK worker method that services one claimed item. When the item isn't a session, `handle_item` ignores it and force-stops it without help from your code. A `work.data.type` condition is therefore unnecessary, and everything that `client.beta.environments.work.poller` yields in Python can go straight to the handler. The method behaves this way under its other names too: `handleItem()` in TypeScript and `HandleItem()` in Go.